**Questions and answers: finding your way through "Deploying Claude Enterprise with confidence"**

These answers concern the Claude Academy course on rolling out Claude Enterprise.

**What do I see first?**
The opening part is called The plan. It holds three lessons: "Five decisions and the frame", "Owners and intake" and "Prerequisites".

**Is there a lesson on spending?**
There are two, both in the part named Spend. "Spend caps" comes first and "Managing spend" comes second.

**Where does the course turn to measurement and adoption?**
Those topics belong to the Visibility part, whose lessons are "Visibility: what you can measure" and "Adoption signals".

**I found only one lesson under Governance. Is something missing?**
No. Governance consists of a single lesson, "Governing customizations".

**Which lesson relates the decisions to each other?**
Look for "How the decisions connect". It is the first lesson of Your rollout, the final part of the course. The word "decisions" also appears in "Five decisions and the frame", but that lesson is at the start, in The plan.

**What is the last lesson?**
"When a new product arrives" is the second lesson of Your rollout and the one that precedes the quiz.

**How many quizzes are there, and how long do they take?**
The course has one quiz, titled "Course quiz", and it comes at the end. Its listed length is 10 minutes.

**What comes after the quiz?**
A completion badge follows it as the final item in the course.